# Briefing: Safeguards in the Law-Student Flashcards Skill

**Subject:** `/law-student:flashcards`, a skill in the `law-student` plugin of Anthropic's GitHub repository anthropics/claude-for-legal.

**Card quality.** Four writing rules govern every card. It covers a single concept, its front asks a question instead of naming a topic, its back states a rule instead of a paragraph (longer answers are split across cards), and it cites where it came from so the student can re-check it while drilling.

**Confidence.** When the student provides an outline, notes or a casebook excerpt, both question and answer are taken from that material. When Claude works from its own knowledge with nothing supplied, the skill has it mark any card stating a rule it is not fully confident of with `[VERIFY: rule — confirm against source]`. For areas Claude does not know well, the instruction is to write fewer cards instead of inventing: "Better to have 8 good cards than 20 where 5 are wrong."

**Citations.** Rules, cases and statutes on cards drawn from model knowledge are AI-generated and unverified. The skill tells students to check them against an outline, a casebook or a research tool (it names Westlaw and CourtListener) before memorizing, because drilling a wrong card to mastery is worse than having no card.

**Real matters.** Claude is told to stop when a question sounds like an actual situation and not a hypothetical. A single sign is enough: real names, addresses or dates, specific dollar amounts, deadlines measured in days, or wording like "my landlord/boss/parent/friend" or "I got a ticket/letter/notice". Claude is then to say that neither it nor the student, who is not yet a lawyer, can give legal advice. It refers the matter to legal aid, the school's clinic, a lawyer referral service or a private attorney, and offers to explain the general concepts as study.